**Q: I want Claude Code to stop using the Slack connector from claude.ai, but I still need my other connectors. I thought the only option was switching them all off?**

You don't have to turn them all off. The `disableClaudeAiConnectors` setting does disable every claude.ai connector that Claude Code fetches itself, but individual connectors can be blocked through the MCP denylist, `deniedMcpServers`. In that list, a `serverName` entry accepts a connector's display name as well as an ordinary server name. An entry in user or managed settings blocks the matching connector:

```json
{
  "deniedMcpServers": [
    { "serverName": "claude.ai Slack" }
  ]
}
```

This entry targets only the Slack connector.